An editor at a trade magazine has one agent check every figure in a long feature against the reporter's files. Early items get careful treatment, later ones look skimmed, and adding "double-check your findings" to the prompt has not helped.

Both symptoms come from using a single context. One agent accumulates every source document as it goes and starts skimming, and a request to double-check is only an instruction, which gets skipped under context pressure.

A Claude Code dynamic workflow makes verification structural. Claude writes a JavaScript script that spawns subagents, each starting with a clean context, and the checking stage runs because the code sequences it. The editor prompts Claude to use a workflow with one verifier per claim and a skeptic stage afterward. Many subagents use substantially more tokens, so a single agent remains right for tasks that fit one context window and need no independent verification.